Priya, an associate at a small investment bank, has a managing director who wants to flip a valuation between pessimistic, expected and optimistic outlooks by changing a single cell. The dcf-model skill, part of the model-builder plugin in Anthropic's anthropics/financial-services GitHub repository, tells Claude to build discounted cash flow (DCF) models that work this way. One cell, the case selector, holds the scenario number. In the skill's example it is $B$6, where 1=Bear, 2=Base and 3=Bull. A consolidation column, typically the next column to the right of the scenario blocks, holds INDEX formulas that pull each assumption from whichever block the selector names:

```
=INDEX([Bear FY1 growth]:[Bull FY1 growth], 1, $B$6)
```

The projection formulas reference that column, so typing 1 into B6 switches them to the Bear assumptions.